`client.messages.create()` with `model`, `max_tokens` and `messages` forms a complete basic request to Claude in the Anthropic Python SDK. The example below, from Claude Academy's "Building with the Claude API" course, sends `claude-haiku-4-5` one user message asking for a one-sentence explanation of quantum computing, caps the response at 1000 tokens, and stores the returned response object in `message`.

```python
from anthropic import Anthropic

client = Anthropic()
model = "claude-haiku-4-5"

message = client.messages.create(
    model=model,
    max_tokens=1000,
    messages=[
        {
            "role": "user",
            "content": "What is quantum computing? Answer in one sentence"
        }
    ]
)
```